**Q: Can I grab element refs once in the Claude Messages API browser toolset and keep reusing them across tabs and page loads?**

No, they have limits on both counts. An element reference, the `ref` string such as "ref_7" inside a `BrowserRefTarget`, comes from a prior `read_page` or `find` result. It is scoped to the tab that produced it, so a reference obtained in one tab does not identify an element in another. References also become stale after navigation or a major re-render of the page. Once the tab has navigated or substantially re-rendered, a new `read_page` or `find` call is the way to obtain current references for tools such as `scroll_to`.